**`overloaded_error` (529) in the Claude API**

`overloaded_error` accompanies HTTP 529 and says the Claude API is temporarily overloaded. It can occur when the API experiences high traffic across all users. The 529 status has a second meaning tied to structured outputs: the API can't compile your JSON output schema right now. In that situation, retry later.